# Code review: a webhook sender for an MCP Events server

The pseudocode below comes from a server implementing webhook delivery under the Model Context Protocol (MCP) Events extension (SEP-3415, created 2026-10-05, status Final).

```
1  webhook-id = event.eventId
2  compute webhook-timestamp and webhook-signature once; reuse on retries
3  send headers: webhook-id, webhook-timestamp, webhook-signature
4  send the verification challenge with a client that follows redirects
5  persist no-expiry subscriptions; keep verification status in memory
```

**Line 1.** `webhook-id` MUST NOT be derived from `eventId`, which originates upstream, may not be header-safe, and is shared by every subscription the event matches. Generate a high-entropy value from ASCII letters, digits, `_` and `-`, unique to one message (one event on one subscription, or one control envelope). Control envelopes, the non-event bodies with a `type` field, use `msg_<type>_<random>`.

**Line 2.** Only `webhook-id` stays fixed across retries. Each attempt MUST regenerate the timestamp and signature, because receivers SHOULD reject a `webhook-timestamp` older than 5 minutes.

**Line 3.** `X-MCP-Subscription-Id` is missing and is mandatory. It carries the subscription `id`, letting the receiver choose its secret without parsing the body, and it is the single MCP-specific addition to Standard Webhooks.

**Line 4.** The challenge, which confirms that an endpoint wants deliveries, MUST use the same SSRF-hardened (server-side request forgery) path as deliveries: validate the IP at delivery time and follow no redirects. Add the per-destination-host rate limit that the extension recommends (SHOULD). Report failures as `lastError` category `challenge_failed`, never as raw endpoint responses.

**Line 5.** An in-memory, TTL-scoped cache is normal, with verification repeated at the next subscribe after a restart. Persisted no-expiry subscriptions resume without resubscribing, so their verification status MUST be stored alongside them.